# The life cycle of a directly applying EFS customer

Some platforms' customers apply to Anthropic themselves for Enterprise Frontier Safeguards (EFS). Five steps then replace the standard eligibility check, profile marking and approval wait (onboarding steps 1–3). It helps to view the customer as moving through four phases.

**Invited.** With a user profile in place, the platform sends the customer "Apply from a vendor's link". When the customer is ready, the platform creates an enrollment link for that user profile, unless the customer reports having linked the user profile for their internal use already.

**Waiting.** The platform retrieves the user profile on a schedule. In the Python SDK:

```python
client = anthropic.Anthropic()

profile = client.user_profiles.retrieve(profile_id)

print(profile.programs)
```

Three feature statuses matter: `storage`, `cmek` and `human_review_exemption`. They all become `active` after Anthropic approves the customer and the customer accepts the EFS terms in the Verification Portal. Approval alone is not enough.

**Approved but not yet live.** The platform sets up the customer's bucket and key. Throughout this phase and the two before it, the customer is served as a customer without EFS. That changes only at the fifth step, adding the user profile ID to every request.

**Live.** The scheduled check keeps running, because the platform may use EFS for this customer only while all three features stay `active`. When EFS needs to end for the customer, the platform does so by moving their traffic.